**Trying a script to get around a blocked host**

Malik, a research analyst, can't get Claude to reach a statistics site from a Slack channel. He suggests a workaround: have Claude run `curl`, or write a small program with a `fetch` call.

In Claude Tag that meets the same rules. Code Claude runs in the sandbox, the isolated environment built for the thread, is subject to the rules of Agent Proxy, the network boundary between the sandbox and everything else. A `curl` command or a `fetch` call is blocked unless its host is allowed by one of three layers: a credential's allowed websites, an allowed domain entry, or the environment's network access setting.

Malik should ask an admin to allow the host. Claude's built-in fetch tool is a different thing from a `fetch` call in code: in an Anthropic-hosted environment, pages it opens follow the environment's network access setting, and domain entries don't apply.